**Q: How have teams hooked API-triggered Claude Code routines into deploys or user feedback?**

Anthropic reported both uses among early users when it launched routines on April 14, 2026. An API routine is a Claude Code automation with its own endpoint and auth token, started by an API call.

In deploy verification, the CD pipeline posts after each deploy. Claude runs smoke checks against the new build, scans error logs for regressions and posts a go/no-go to the release channel.

In feedback resolution, a docs feedback widget or an internal dashboard posts the report. Claude opens a session against the repo with the issue in context and drafts the change.